An application that removes old screenshots from a computer use history, on a Claude model with preserved thinking, can leave the cleanup of invalidated thinking blocks to the API. Starting with the first pruned request and continuing on all requests after it, the application includes this JSON field:

```json
"thinking": {
  "type": "adaptive",
  "block_binding": {"prefix_mismatch_behavior": "drop_block"}
}
```

The thinking type has to be `"adaptive"`, and `"drop_block"` is the value that asks for the drop. Each of those requests also carries the beta header `thinking-binding-controls-2026-08-01`.